Nothing is stripped from Claude's reply before parsing in Anthropic's Python content moderation examples. The code walks `response.content`, takes the first block of type `"text"`, and passes its `.text` to `json.loads` unchanged.

```python
text_block = next(block for block in response.content if block.type == "text")
assessment = json.loads(text_block.text)
```

The prompts request output in that bare form. Both `moderate_message` (binary verdict) and `assess_risk_level` (graded verdict) tell Claude, "Do not include markdown formatting or code fences in your response," alongside the line "Respond with ONLY a JSON object."